**Q: Writing a parser for Claude API tool calls. What fields will I find, and are the arguments a string I have to decode?**

The arguments arrive as an object. When Claude calls a client tool (one that your code runs), the Messages API response has a `stop_reason` of `tool_use` and one or more `tool_use` content blocks. Each block has:

- `id`: a unique identifier for that particular block
- `name`: the tool being used
- `input`: an object with the input passed to the tool

```json
{
  "type": "tool_use",
  "id": "toolu_01A09q90qw90lq917835lq9",
  "name": "get_weather",
  "input": { "location": "San Francisco, CA" }
}
```

Have the parser loop over the whole `content` array, since a single response can contain several of these blocks.